**Asking for a purchase before a wallet is connected**

A request such as "Reorder ink for the office printer" involves paying for something. In Claude Duet, the research preview for US users on Pro and Max plans, a request of that kind brings up a suggestion to connect Stripe's digital wallet, Link. The avatar menu is therefore not the only place where a user encounters the option. Paying through the wallet still requires a US payment method and the user's approval of the amount.